Asking for a larger spend cap or higher rate limits on Claude Platform on AWS through the Claude Console depends on permissions in two places. In the Console, the requester needs the Admin role. In IAM, the requester needs the `ListAccountRateLimitIncreaseRequests` action and the `CreateAccountRateLimitIncreaseRequest` action. With those in place, the request is made on the Rate limits page, where the button for this platform reads **Request higher limits**.